**A customer-bucket role that holds no KMS permission**

One IAM role in a customer-held Amazon S3 bucket for Enterprise Frontier Safeguards (EFS) can do exactly two things: see which object versions exist under `media/*` and `safeguards-data/media/*` (`s3:ListBucketVersions`), and remove versions there for good (`s3:DeleteObjectVersion`). Its policy gives it nothing on the bucket's KMS key and nothing on any other prefix. This is the media-erasure role, and its policy is named `anthropic-media-erasure`. These permissions appear in the review-only copy of the Terraform setup file, while the file to run comes from the **Connect storage** dialog box.